By trial and error, a developer of a campground reservation bot has been filling a spreadsheet: which Claude model strings succeed in which AWS region on Amazon Bedrock. Each row costs a test call.

AWS already publishes this in its Anthropic model cards. The cards list each model's inference profile IDs (prefix plus base model ID, such as `us.anthropic.claude-sonnet-5-5`) and the regions where each ID works. A card can also show regions where the base model ID is accepted with no prefix, the exception to the HTTP 400 error returned in most regions.

The Claude Opus 5.6 card solves another failing row in the spreadsheet. Bedrock rejects requests to that model when data retention is off and the account isn't confirmed for zero data retention. The card gives the instructions for turning on 30-day retention.